Before she lets a script run on a test machine, desktop administrator Fatima wants to know exactly what it will leave behind. The script in question installs a local copy of the Claude Office add-in's manifest so that Office loads it without a central deployment, a step called sideloading.

The sideload scripts in Anthropic's claude-for-msft-365-install plugin, `scripts/sideload-addin.sh` and `scripts/sideload-addin.ps1`, read the `<Id>` from the manifest and install it differently on each platform.

On macOS the result is a file. The script places `<Id>.manifest.xml` in each Office app's `Documents/wef` folder.

On Windows the result is a registry value, named by the `<Id>`, under this key:

```
HKCU:\SOFTWARE\Microsoft\Office\16.0\Wef\Developer
```

Fatima can therefore look in the `Documents/wef` folders on a Mac, or at that registry key on a PC, and find the entry by the add-in's `<Id>`.